**Q: My translation agents keep doing tiny amounts of work per pass, like they're afraid of getting something wrong. Is there a known fix?**

Anthropic's July 16, 2026 article on code migrations with Claude Code reports this for step 3, the bulk translation step: agents can be overly cautious about how much work they do. It doesn't tie the behavior to a particular model. The fix can be a blunt, emphatic prompt instruction, with the context that the compiler will catch mistakes in the next step.

Anything the translator can't execute confidently gets flagged with a comment in this form:

```
// TODO(port): <reason>
```

Those flagged items are dealt with in step 4, the compile step.